**Location scopes on the Zoom Phone Dashboard**

`phone:read:realtime_location_users`, `phone:read:realtime_location_devices` and `phone:read:list_tracked_locations` are Zoom Phone Dashboard granular OAuth scopes listed in the granular scopes reference of the partner-built Zoom plugin in anthropics/knowledge-work-plugins. Each is used with an `:admin` or `:master` suffix, and each belongs to one endpoint that lists location information, as shown here.

```
phone:read:realtime_location_users     # List real time location for users
phone:read:realtime_location_devices   # List real time location for IP phones
phone:read:list_tracked_locations      # List tracked locations
```